**Briefing: what the Celayix plugin offers and who stands behind it**

*What it is.* The Celayix plugin is a Claude marketplace listing published by Celayix. It gives an LLM direct query access to Celayix workforce management data covering employees, shifts, customers, sites, services, time off and qualifications.

*What it can read.* Eight tools are included. Most of their names line up with the data areas: `read_employees` for employees, `read_customers` for customers, `read_sites` for sites, `read_services` for services, `read_qualifications` for qualifications and `read_time_off_requests` for time off. Two tools carry shifts in their names, `read_shifts` and `read_shift_log`.

*How access is set up.* A user signs in a single time using a Celayix MCP token, which is created through the Celayix Token API. From then on the sessions are generated automatically, and none of the eight tools asks for its own login.

*Who made it.* The listing's developer tier reads "Verified". That tier is reserved for plugins whose developers have had their identity verified by Anthropic, and the developer named on this listing is Celayix.